**Checking batches from a terminal with an API key**

With an API key stored in `$ANTHROPIC_API_KEY`, a single terminal command retrieves a page of Message Batches from the Claude API:

```bash
curl https://api.anthropic.com/v1/messages/batches \
    -H 'anthropic-version: 2026-10-21' \
    -H "Authorization: Bearer $ANTHROPIC_API_KEY"
```

The key follows the word `Bearer` in the `Authorization` header, and the version string `2026-10-21` goes in `anthropic-version`. No query parameters are included, so the default page size of 20 applies. This request is `GET /v1/messages/batches`, the List Message Batches endpoint.